The Messages API handles the standard API calls that generate Claude responses, using the `/v1/messages` endpoint. These calls are eligible for zero data retention, abbreviated ZDR, one of the data handling options on Claude Platform. The eligibility comes with a condition: restrictions apply to the group of models called Covered Models.